Claude Fable 5 brings behavioral differences from Claude Opus 4.8 that might call for edits to prompts or to scaffolding, the code and setup that surround the model. A move to it is also an occasion for an audit. Because the capability improvement is large, it makes sense to go through existing instructions, tools, and guardrails and ask of each one whether Claude Fable 5 still needs it.